Internal transfers account for several kinds of financial issue in TRES Finance. A transfer without a matching counterpart is reported as `no_opposite_tx`, and a circular dependency found while matching transfers appears as `circular_internal_sbxs`. A skipped sub-transaction, such as an internal transfer to the same account, is labeled `ignored`. Separately, minor rounding during the cost basis calculation produces a low severity issue typed `result_was_rounded`. These lowercase `type` strings are explained in the tres-cost-basis skill of the TRES Finance plugin for Claude Code.